The `max_tokens` setting of a Claude API request acts as a backstop on output length and is not a knob for tuning cost. The model never sees the number, so it cannot plan an answer to fit inside it. When generation reaches the limit, the response is cut off mid-thought and reports this stop reason:

```json
"stop_reason": "max_tokens"
```